**Planning history-edit recovery for a Foundry deployment**

Claude Mythos 5.1 on Foundry applies the history-editing check to every account, so an edited conversation can return the "bound to a different conversation" 400 there. Recovery through `prefix_mismatch_behavior: "drop_block"` can't be assumed on Foundry, because the beta behind that field is unconfirmed on that platform. Stripping the affected `thinking` blocks is the other recovery route. The four platforms with confirmed availability are Vertex, Bedrock, Claude Platform on AWS and the Claude API, and the beta's name is `thinking-binding-controls-2026-08-01`.